**Finding the model and configuration behind a Managed Agents thread**

Which model and settings go with a thread can be read from the List Session Threads response (`GET /v1/sessions/{session_id}/threads`, Claude API beta). In its example, a `model` object holds `id` (`claude-opus-5-5`), `effort`, `inference_geo` and `speed`. Next to it are `name`, `description`, `system`, `version`, `mcp_servers`, `skills`, `tools` and `execution_identity`, shown as `{"type": "service_account"}`. All of these belong to the thread's `agent` object, whose type is `"agent"` and whose ID starts with `agent_`.